# Reviewer's Briefing: Code Style in claude-quickstarts

Anthropic's claude-quickstarts repository sets its style rules in a development guide, CLAUDE.md. A reviewer checks some rules everywhere and others per project.

**In every quickstart.** Look for the acronym "CMA", which the guide bans. Comments and prose should read "Managed Agents" or "Claude Managed Agents". Identifiers, file names and log prefixes need the spelled-out name too, so `cma.ts` should become `managed-agents.ts` and the prefix `[cma]` should become `[managed-agent]`.

**Computer-Use Demo (Python).** This project lets Claude control a desktop computer. Classes take PascalCase, while functions and variables take snake_case. All parameters and returns have type annotations. Tool errors use the custom `ToolError`, imports are ordered by isort with combine-as-imports, and class design relies on dataclasses and abstract base classes. The checking tools are `pyright` for types, `ruff check .` for linting, `ruff format .` for formatting and `pytest` for tests. One test can be isolated with `pytest tests/path_to_test.py::test_name -v`.

**Customer Support Agent (TypeScript).** Expect strict mode with proper interfaces. Components are written as functions and use React hooks, UI pieces come from the shadcn/ui components library, and the ESLint Next.js configuration decides formatting.

**Financial Data Analyst (TypeScript).** Strict mode applies here as well, with proper type definitions. Function components carry type annotations, React hooks hold state, and data visualization is done with the Recharts library. To try a change, run `npm install` and `npm run dev`. The lint and build commands are `npm run lint` and `npm run build`.